Expensify plays a read-only role in the tax-prep skill of Anthropic's small-business plugin. When it is connected, the skill tells Claude to surface the total and the count of expenses with no receipt attached, alongside the estimate. The skill's reasoning is that an unsubstantiated deduction is the item the accountant will ask about first, and that it is cheaper to find now than in April.